**Q: I'm looking through Anthropic's Claude for Financial Advisors plugin. What does its compliance skill use as a reference for the rules, and how current is it?**

A: The compliance skill includes a reference file, `skills/compliance/references/sec-compliance-checklist.md`, titled "SEC Compliance Checklist for Client-Facing Content." It describes itself as a snapshot of the rules as of July 2026. For high-stakes reviews it says to verify against current SEC guidance, and it names the sec.gov Marketing Rule FAQ and the Division of Examinations Risk Alerts. Its later sections cover language red flags, a library of required or typical disclosures, books and records under Rule 204-2, broker-dealer rules, and a rubric that assigns a verdict of Fail, Flag or Note.